An idle poller is a process that keeps checking the queue when no work is waiting. Self-hosted Claude Managed Agents (beta) deployments can do without one, provided you host a webhook endpoint reachable by Anthropic. A handler behind that endpoint begins polling when `session.status_run_started` fires. This is the webhook-triggered worker. Build it on an SDK worker in Python, TypeScript or Go, because the `ant` CLI worker has no support for being triggered by webhooks.